A newsletter editor uses an in-house tool built on Claude. He pastes in a long report with "Summarize this long text," reads the result, and replies that the summary needs more focus on budget figures. The tool's developer wonders what that one-line reply makes Claude process.

The follow-up request holds three things: the original user message with the full report, Claude's previous response, and the new message. Without prompt caching, Claude reprocesses the original message from the beginning, even though it analyzed identical content moments before and then discarded the work.

Prompt caching suits this pattern. Claude writes its processing of the first message to a cache and reads it back on the follow-up. The developer should resend the original message unchanged, since exact matches are required. According to the Claude Academy course on Google Cloud's Vertex AI, the cache lives for only 5 minutes.